**Tokens that top-level usage leaves out**

Reading only the top-level `usage` numbers of a beta Messages API response from the Claude API misses one category of tokens: those spent when the server compacted the conversation by summarizing the context that it closed. To account for that work, open the per-iteration breakdown in `usage.iterations` and look for entries whose `type` is `compaction`. Their input, output and cache counts are reported there and are excluded from the top-level fields.